**Q: I assume "The path to an AI-native SDLC" replaces Anthropic's original playbook, so I can skip the older one?**

No. The authors of the December 17, 2026 article said the original AI-native SDLC playbook and the free Claude Academy course remain the best place to understand the final state of an AI-enabled software development lifecycle. The newer article goes deeper into one question they heard most often from technical and business leaders: "how do we get started?" They gave two reasons for expanding the guidance. Anthropic had worked with more teams with different levels of maturity, tech debt, budget and organizational structure. It had also launched Claude Ship and made significant updates to Claude Security.